A software vendor whose Hindi and Italian features might be deployed on any supported platform needs the interface for which Claude's multilingual support is listed everywhere. Managed Agents does not meet that need, as its listing is limited to Claude Models on Google Cloud (Anthropic managed), Claude Platform on AWS and the Claude API. The interface that does meet it is the Messages API, which appears on those three and also on Microsoft Foundry, both Amazon Bedrock offerings and the Google managed offering on Google Cloud.